**`/law-student:exam-forecast [class]`**

`/law-student:exam-forecast [class]` is a skill in the Law Student Plugin, which belongs to Anthropic's claude-for-legal repository. Given a class, it analyzes past exams from the same professor and forecasts the upcoming exam. The plugin's README describes such a forecast as a weighting for study time, not a prediction, and the skill notes this with the marker `[UNCERTAIN — framing]`.

```
/law-student:exam-forecast [class]
```